**Decision guide: does the Seametric Mobile Analytics plugin fit the job?**

The Claude marketplace lists a plugin called Seametric Mobile Analytics for people who want to put questions to Claude about their mobile apps and games. Two checks against its listing show whether a given job falls within its described scope.

**First check: is the job a question or a change?** Seametric describes its plugin as read-only, meaning it looks at data without editing anything. According to the listing, Seametric never changes campaigns, budgets, apps or store listings. Asking how much was spent on TikTok ads is a question and fits. Raising a Snapchat budget, editing a Google Ads campaign or rewriting a store listing is a change, and it has to be done somewhere other than this plugin.

**Second check: is the topic one that the listing names?** The table matches each topic to its service.

| A question about | Service named in the listing |
|---|---|
| Ad spend | Google Ads, Meta, TikTok, Snapchat |
| Crash rates | Google Play |
| Subscriptions | RevenueCat |
| Ad earnings | AdMob |
| Users and revenue | Firebase/GA4 |

A game developer who wants to know about RevenueCat subscriptions or AdMob earnings passes both checks, since each is a question on a listed topic. A developer who reviews ad spend across the four advertising platforms and then decides to move budget between them passes both checks for the review only, because Seametric leaves budgets untouched.